An agent in Claude Managed Agents can get results from an authenticated non-MCP API or CLI without the key ever entering its container. The agent only asks for the call. The developer's orchestrator, meaning the process consuming the SSE event stream, holds the API key, token or service-account credential and does the work. A custom tool declared on the agent carries this exchange: the request is an allowed `agent.custom_tool_use` event, and the answer is a `user.custom_tool_result` event.